**When `spend limit reached` calls for the gateway operator**

`spend limit reached` in Claude Code means a Claude apps gateway has blocked you at a spend cap its operator set. Ask the gateway operator to raise the cap in any of three situations: the message shows no reset time or date, your requests are still blocked after the reset has passed, or you hit the cap routinely.